**Full tool list for MCP Memory?**

The MCP Memory plugin by Mnemoverse, which the developer describes as hosted persistent memory for AI agents, provides 12 tools. Its listing in the Claude marketplace on claude.com gives them in this order:

```
memory_write
memory_read
memory_list_recent
memory_feedback
memory_stats
memory_delete
memory_delete_domain
memory_create_room
memory_invite_to_room
memory_join_room
memory_list_rooms
vault_list
```

Eleven of the names begin with the prefix `memory_`, and `vault_list` is the only one that does not. Four of the twelve have "room" or "rooms" in their names, and two have "delete".